The cold-start-interview skill of `legal-builder-hub` (anthropics/claude-for-legal) separates its questions by the effort they take. Practice area and industry are tap-through questions, but "what's the thing you do most" needs a real answer. For a question that needs more than a quick tap, the skill tells Claude to say explicitly "This one needs a typed answer — I'll wait" and not to move to the next question until the user responds.